**Getting the real webhook secret for the Daytona demo**

A `whsec_...` secret is issued once a webhook URL has been registered in the Console under Manage -> Webhooks. For the claude-quickstarts Daytona demo, the registration is for `session.status_run_started` and belongs in the workspace that holds the environment. Until then `ANTHROPIC_WEBHOOK_SECRET` carries a placeholder, which is swapped for the issued value, followed by a restart. The URL points to a host that serves HTTPS and reaches the Daytona API, such as Fly, Render or a tunnelled VM, running the orchestrator `daytona_webhook.py`.